Two identical machines stand side by side in a core facility, and the facility technician needs each converted result to say which physical machine produced it.

The Allotrope Simple Model (ASM), a JSON-based standard for laboratory instrument data, handles this with the device system document. The ASM schema overview in Anthropic's instrument-data-to-allotrope skill, from the bio-research plugin, states that every ASM output must include one. It carries three fields. `equipment serial number` holds the serial of the main instrument, `product manufacturer` holds the vendor name, and `device document` is an array of the instrument's sub-components, such as probes and pods. The technician puts each machine's own serial in `equipment serial number`, which tells the two otherwise identical instruments apart, and lists their parts in `device document`.